A team lead planning a first research report on a company sees that the forecast workbook is finished and asks what depends on it. She wants to know which later pieces of work use its numbers.

In the initiating-coverage skill from Anthropic's anthropics/financial-services repository, the Excel financial model built in Task 2 (Financial Modeling) feeds three later tasks. Task 3 (Valuation) uses its DCF inputs and projected financials; the model has a DCF Inputs tab prepared for that purpose. Task 4 (Charts) uses its data for revenue trends, margin charts and scenario comparisons. Task 5 (Report Assembly) uses its financial data for the report's tables and analysis.

For her plan, the valuation, the charts and the assembled report all draw on the Task 2 workbook, so she schedules those three tasks after the model is complete.